`claude-sonnet-5-6` identifies Claude Sonnet 5.6 in requests. Anthropic launched this model on December 21, 2026, and described it as built for well-scoped work of three kinds: coding, agent, and enterprise workloads. Pricing at launch was $2 USD per MTok of input and $10 USD per MTok of output, where MTok means one million tokens. An output token on Claude Sonnet 5.6 therefore cost five times as much as an input token.